**When an MCP client leaves out requested information**

A client's `inputResponses` object, its answers to the server's previous `inputRequests`, can arrive with gaps. What the server does depends on whether it needs the omitted data to process the request. If it does, the recommended action (SHOULD) is to request that data a second time by returning a new `InputRequiredResult`. This error-handling guidance appears in Model Context Protocol SEP-2322, titled Multi Round-Trip Requests and created 2026-02-03, which is Final and not updated for subsequent protocol changes.